Revenue growth of 1000% "since January" is the figure Anthropic's customer story attached to one company's expansion. The story said the growth was helped by giving users all-in-one access to the latest and most powerful large language models, with Claude among them. The company was You.com, the productivity platform for research, problem solving and workflow automation with AI agents.